**Questions and answers: the statistical-analysis skill and extreme values**

*Where does the skill come from?*
It ships in the Data Analyst plugin in Anthropic's knowledge-work-plugins GitHub repository. After the marketplace is added with `claude plugin marketplace add anthropics/knowledge-work-plugins`, the command `claude plugin install data@knowledge-work-plugins` installs the plugin. The skill is marked `user-invocable: false`, and it spans descriptive statistics, trend analysis, outlier detection, hypothesis testing and guidance on when statistical claims deserve caution.

*Which tasks is it meant for?*
Its description names five: analyzing distributions, testing for significance, detecting anomalies, computing correlations and interpreting statistical results.

*How does it describe the tails of a distribution?*
Through percentiles, which it recommends because they tell a richer story than the mean alone. At the low end, p1 is the bottom 1% or floor and p5 is the low end of the normal range. At the high end, p90 marks the top 10% or power users, p95 the high end of the normal range, and p99 the top 1% or extreme users. The middle is covered by p25 (first quartile), p50 (median, the typical user) and p75 (third quartile).

*What is its simplest outlier test?*
The percentile method, which flags values outside the 0.01 and 0.99 quantiles:

```python
outliers = df[(df['value'] < df['value'].quantile(0.01)) |
              (df['value'] > df['value'].quantile(0.99))]
```

*Are there others?*
Two. The z-score method, for normally distributed data, flags values more than 3 standard deviations from the mean. The IQR method, robust to non-normal distributions, flags values under Q1 - 1.5 * IQR or over Q3 + 1.5 * IQR, where IQR is Q3 - Q1, the third quartile minus the first.